Priya is writing a Windows program that lists who is in a Zoom meeting and also reads the raw picture frames. The compiler complains about an audio-related method it can't understand and about a video frame type it has never seen.

Her errors are `C3646: 'GetAudioJoinType': unknown override specifier` and use of the undefined type `YUVRawDataI420`. The Zoom plugin's troubleshooting checklist for the Zoom Meeting SDK on Windows, part of Anthropic's knowledge-work-plugins repository, has two header rules that apply. First, `meeting_audio_interface.h` has to be included before `meeting_participants_ctrl_interface.h`. Second, `zoom_sdk_raw_data_def.h` has to be included whenever the code uses raw video data. Since Priya works with both participants and raw frames, she moves the audio header above the participants header and adds the raw data header.